The accessibility-review skill of Anthropic's Design plugin, found in the knowledge-work-plugins repository, places four criteria under Operable in its WCAG 2.1 AA quick reference. According to that list, 2.1.1 means all functionality is available via keyboard, 2.4.3 calls for a logical focus order, 2.4.7 calls for a visible focus indicator, and 2.5.5 asks for touch targets of at least 44x44 CSS pixels.